Room has to be made before a second install joins a Claude Enterprise MCP tunnel for a certificate option change, because past three tunnel clients (pods and hosts) one can be refused. Take a tunnel with two added hosts. The opening step there is to remove one added host, which is added back later, once the second install has passed its tool call test.